**Q: I'm new to this. Claude can read long prompts, so what do I gain by sending several small requests in a row?**

You gain focus. Sending several small requests in order is called a chaining workflow, and one of its key benefits is that each request keeps Claude working on a single aspect of the overall task.

Suppose you want a technical article with a professional tone, no emojis and no mention of an AI author. A single prompt asks Claude to write the article and honor every rule simultaneously. In a chain, the first request produces the article, and the second asks Claude only to revise it according to a short list of specific instructions, which is a clear and narrow job.